At a regional hospital's IT department, Grace is assigning project hours to a team manager and to two technicians who carry the pager. She had planned to load them the same as her developers and wants to check that assumption.

The utilization targets in the capacity-plan skill of Anthropic's Operations plugin set lower figures for both roles than the 75-80% given to individual contributors and specialists. Managers get a target of 60-70%, because management overhead, meetings and 1:1s take up their time. On-call or support roles get 50-60%, since interrupt-driven work is unpredictable. Utilization here is the portion of working hours allocated. Using `/capacity-plan`, Grace would hold her manager to 60-70% and her two pager-carrying technicians to 50-60%.